**Worked example: trimming cost in a coding assistant on Claude Opus 4.8**

A team ships a coding assistant built on Claude Opus 4.8. It edits code in a chat with the user and then checks the resulting app on screen. The team wants lower spend without losing quality.

*Step 1: look at the conversation pattern.* Users open with "fix the form" and supply details over many messages. Claude Opus 4.8 tends to consume more tokens in multi-turn interactive use than in single-turn autonomous runs, chiefly because it reasons more after user turns. That reasoning can help coherence, instruction following and coding in long sessions. However, vague requests delivered gradually tend to hurt token efficiency and sometimes performance.

*Step 2: change the product.* The team adds an auto mode, removes required interactions, and runs at `xhigh` effort (`high` is the other recommended level). A new intake form collects the task, intent and constraints for the first human turn. Claude Opus 4.8 is more autonomous than prior models, so a complete opening brief helps it perform at its best.

*Step 3: pick the checking tool.* For checks inside webpages, the team uses the browser use tool, `browser_toolset_20260801`. For other on-screen checks it uses computer use, which Claude Opus 4.8 supports through the `computer_toolset_20260801` toolset and the `computer_20251124` tool version.

*Step 4: size the computer use images.* The maximum is 2576px / 3.75MP, but Anthropic's internal tests found 1080p a good compromise between cost and performance. Because this workload is especially cost-sensitive, the team compares 1080p with 720p and 1366×768, the cheaper options with strong performance. It also varies effort in those runs and chooses from its own results.